Kenji builds a Model Context Protocol (MCP) server for a design studio's asset library. Designers want to hand image files to his tools without stuffing them into the call itself, and they want to browse, search and update the library rather than fetch one item at a time.

Two Experimental MCP extension repositories cover this ground. `experimental-ext-file-uploads` deals with moving files between a client and a tool out of band. `experimental-ext-filesystems` deals with operations on Resources beyond a single read, such as listing, search and writes.

Everything in a repository with the `experimental-ext-` prefix is at the Experimental stage, where any change can happen at any time without notice and the design may disappear. Kenji can prototype against either one, but he should pin to a tag or commit, and he must opt in explicitly because MCP extensions are disabled by default.